Keep the private key out of whatever you upload when registering a CA certificate on an MCP tunnel, a Claude Platform feature in research preview. Key material is rejected, and so is anything other than a `BEGIN CERTIFICATE` block. What passes is a PEM block pasted as text, or a file of at most 8 kB with the extension `.pem`, `.crt`, or `.cer`, either dragged onto the text area or picked with **Choose file**. These checks are made by the **Add certificate** modal window in the Claude Console.